Three columns are blank in a spreadsheet at a drone-mapping firm: the end dates for the secrets that keep Claude connected to the flight-log server. The developer filling them in expected to find everything on one admin screen.

For a Claude Enterprise MCP tunnel, the dates come from three places, depending on the certificate option.

| Where the date comes from | Credential | Certificate option |
| --- | --- | --- |
| The tunnel's page in claude.ai | Connect token | All |
| The tunnel's page in claude.ai | Certificate authority (CA) | Setup token or your own CA |
| Your install | Server certificate | Setup token or your own CA |
| Set by you | Server certificate and CA | Your own server certificate |

This firm used a setup token. An Owner or Primary Owner reads two dates on the page under **Organization settings > Tunnels**, and the developer reads the third from the install.